A genealogy research app handles overflow in two ways: it sometimes sends a turn to a different Claude model, and sometimes to a second, unlinked organization on the Claude API. On Claude Opus 5.6, both routes lose the model's earlier reasoning about a family tree.

That reasoning lives in thinking blocks. Claude Opus 5.5's blocks carry over to several other models and aren't tied to an account. Claude Opus 5.6's blocks don't carry over, so the API drops them from requests to other models. They also work only in the account that produced them or a linked one, and are dropped elsewhere.

For model switches, the app should keep sending the full history, so that Claude Opus 5.6 can read its blocks after a switch back. For accounts (organizations, on the Claude API), each conversation should continue where it started.